Two flags of the `ant` CLI, `--transform-error` and `--format-error`, apply to error responses from the Claude API. They behave the way `--transform` and `--format` do, with the error response as their target. One case deserves attention in scripts: if the expression given to `--transform-error` matches nothing, the CLI prints the whole response body. An expression that selects the message field looks like this:

```bash
ant beta:agents retrieve --agent-id agent_011CZZVDfwpymJkThABEftc3 \
  --transform-error error.message --raw-output
```